The build image at a warehouse-robotics firm still ships Terraform 1.3, and an engineer hopes to use it to create two storage buckets for Claude from a single folder. Both parts of that plan need to change.

The Terraform setup file for an Enterprise Frontier Safeguards (EFS) customer-held bucket on Claude Platform declares these requirements:

```hcl
required_version = ">= 1.5.0"
required_providers {
  aws = {
    source  = "hashicorp/aws"
    version = ">= 5.0, <= 6.75.0"
  }
}
```

That means Terraform 1.5 or later and AWS provider 5.x or 6.x. A provider version outside the range should be tested first. Each bucket gets a directory of its own, containing the setup file and nothing else, so two buckets need two directories. The engineer applies the file unmodified, signs in with credentials for the AWS account that will own the bucket, and reads every plan before applying it.